**My understanding is that Claude's Docs, Slides, and Design left beta and even Free users get them, while the dashboard tool launched as a beta. Do I have that straight?**

Yes. One Anthropic announcement, "Build live dashboards and animate explainers with Claude," carried both pieces of news. It released Claude Dashboards, for building live dashboards, and Claude Motion, for animating explainers, in beta. It also moved Docs, Slides, and Design out of beta and made them available on every Claude plan, including Free. The statement about every plan applies to Docs, Slides, and Design, the three that came out of beta.